**Getting tests to run in a cloud session**

To have tests executed in a Claude Code cloud session, state it in the prompt, because Claude runs the commands on the VM for you. An instruction like "run pytest after each change" sets up repeated checks, and "fix the failing tests in `tests/`" points Claude at a directory. Nothing extra has to be configured when the runner ships with a pre-installed toolchain, as pytest does for Python and cargo test does for Rust.